**Version-by-version walk: Claude Opus system cards from 4.1 to 5.5**

Seven Claude Opus versions from 4.1 through 5.5 each have a system card, Anthropic's detailed document about a model, that names Opus alone. All seven addresses follow the same shape on www.anthropic.com. What changes from step to step is which neighboring documents exist.

**4.1.** Claude Opus 4.1 is documented at https://www.anthropic.com/claude-opus-4-1-system-card. This is distinct from the Claude 4 System Card (https://www.anthropic.com/claude-4-system-card), which treats the Claude 4 models as one group.

**4.5.** The Claude Opus 4.5 card is https://www.anthropic.com/claude-opus-4-5-system-card. It has two same-version neighbors, one for Claude Sonnet 4.5 (https://www.anthropic.com/claude-sonnet-4-5-system-card) and one for Claude Haiku 4.5 (https://www.anthropic.com/claude-haiku-4-5-system-card).

**4.6.** Claude Opus 4.6 is covered by https://www.anthropic.com/claude-opus-4-6-system-card, and Claude Sonnet 4.6 is covered separately by https://www.anthropic.com/claude-sonnet-4-6-system-card.

**4.7 and 4.8.** These are two documents: https://www.anthropic.com/claude-opus-4-7-system-card for Claude Opus 4.7 and https://www.anthropic.com/claude-opus-4-8-system-card for Claude Opus 4.8.

**5.** The Claude Opus 5 System Card is at https://www.anthropic.com/claude-opus-5-system-card. The version appears in the address as a single "5".

**5.5.** Claude Opus 5.5 is not folded into the Opus 5 document. It has the Claude Opus 5.5 System Card at https://www.anthropic.com/claude-opus-5-5-system-card.

A developer who compares Claude Opus 4.8 with Claude Opus 5, for example, reads two cards, and adding Claude Opus 5.5 to the comparison adds a third.